**Q: Clicked Enable on a disabled Claude OpenTelemetry destination and it now shows Failing with the same old error. Did re-enabling not work?**

It may have worked. After you enable a destination, export starts again within about a minute, and the Delivery column can keep showing **Failing** with the previous error until the next delivery happens.

The full procedure in the Claude Console is:

1. Fix whatever caused the destination to be disabled.
2. On the OpenTelemetry settings page, set the **Workspace** filter to **All** and click the destination.
3. Click **Send test** to check the fix.
4. Click **Enable**.

Then send a request in a workspace that the destination covers and check the column again, allowing for its delay of up to a minute. Spans that the Claude API dropped while the destination was disabled aren't sent afterward.